A review of hundreds of documents is the kind of job that arrives in many separate pieces. For large work of that shape, Anthropic added a way for one agent to take on the whole task inside Claude Managed Agents. The feature is called dynamic workflows, and Anthropic announced it in beta on October 9, 2026.